An administrator holding a private, self-signed root with a 2,048-bit RSA key, dedicated to a Claude Enterprise MCP tunnel, needs to know where that key is allowed. It can't serve under **Your own CA**, the certificate option that takes only ECDSA for the certificate authority (CA) key. The size sits exactly at the RSA minimum of the other option, which accepts both RSA and ECDSA: **Your own server certificate**.